**Where SSH Code sessions in Claude Desktop on 3P find AWS files**

*We moved our AWS config directory out of users' home folders on their workstations. Where will Code sessions over SSH look for the AWS files on the remote host?*

Claude Desktop on 3P takes the folder set in `inferenceBedrockAwsDir` ("AWS config directory," the folder with the AWS config/credentials files) and, for Code sessions over SSH, reads the AWS files from the same folder under the user's home folder on the host.

Your move changes that. When the configured folder is not inside the home folder on the local computer, the SSH sessions need a launcher. With the folder inside the local home folder, each user's AWS files go in the matching folder under their home folder on the host.